An empty reply box or a quiet phone line makes a wait feel long before Claude has shown any output. The application can fill that gap by streaming the response, using the thinking display, showing a status line such as "Checking your order", or playing a spoken holding phrase. Perceived time improves more than real time does, and the first text can even arrive later because of a display setting. These Claude API levers concern what the user sees while waiting.